**What actually ends up in my bucket if I use my own storage with Enterprise Frontier Safeguards?**

Customer-owned storage under Anthropic's Enterprise Frontier Safeguards (EFS, currently in beta) can hold three categories of data. Sealed Safety Data is prompts, responses, and model reasoning, encrypted in Anthropic's format. Transcripts are readable copies of prompts and responses for your team. Safety Correspondence covers Safety Cases, Safety Notices, and your Safety Case Responses.

Treat the three as distinct, because two things vary between them. The first is who can read the data. The second is what happens when Anthropic is unable to write to your bucket.